When AWS credentials sit in custom variables like `MY_KEY_ID`, `MY_SECRET_KEY` and `MY_SESSION_TOKEN`, first mask each one's entire value in Claude Code's `sandbox.credentials.envVars`; entries using `extract` or `decode` don't qualify. Next assign each variable a role, remembering that no variable may occupy more than one slot among all pairs. The session token role can be omitted. The roles are `accessKeyIdVar`, `secretAccessKeyVar` and `sessionTokenVar`, written as an object in `sandbox.credentials.awsPairs`:

```json
{"accessKeyIdVar": "MY_KEY_ID", "secretAccessKeyVar": "MY_SECRET_KEY", "sessionTokenVar": "MY_SESSION_TOKEN"}
```